**Our redesign decisions are spread over Slack, a kickoff doc and a pile of screenshots people pasted. Can Claude turn that mess into something I can bring to review?**

Yes. Claude Cowork suits this job, and Claude Academy has a use case for it called "Design spec from scattered threads," listed at about 10 minutes. The result is a single review-ready design spec assembled from Slack threads, meeting notes and screenshots. You collect those files in a working folder on your machine, point Claude at it, and ask for one spec with the sections your review expects. Claude reads the folder and writes the finished spec back into it. Connectors for Slack and Notion, plus Figma if you want it, let Claude work with those tools directly.